**Q: I assumed `make reset` in riv2025-long-horizon-coding-agent-demo only tidies my local checkout and leaves GitHub and AWS alone. Safe to run?**

That assumption is mistaken. In Anthropic's archived re:Invent 2025 coding agent demo, `make reset` wipes agent state on GitHub and AWS as well. It does the following:

- It deletes the `agent-runtime` branch, where the agent commits its work, both locally and remotely.
- It closes all open issues labeled `agent-building`.
- It deletes the AWS SSM parameters `/claude-code/current-issue`, `/claude-code/session-id` and `/claude-code/infra/deploy-state`.
- It empties the S3 screenshots and previews buckets.
- It invalidates the CloudFront caches.

The repository's CLAUDE.md describes it as the way to "wipe everything and start fresh", and its deployment sequence runs it before `make launch`.